**Q: Am I right that in the code-modernization plugin a script, and not Claude, rules on whether the old and new outputs match?**

Yes. When the legacy code can run locally, the `modernize-transform` command has Claude save outputs from both systems, list the pairs in `cases.json`, and run the plugin's comparison script:

```
python3 "${CLAUDE_PLUGIN_ROOT}/scripts/compare.py" analysis/$system/equivalence/cases.json --out analysis/$system/EQUIVALENCE.json
```

Here `$system` is the name of the legacy system being modernized. The script reads the listed pairs and writes its result to `analysis/$system/EQUIVALENCE.json`. The command's instruction to Claude is explicit on this point: "That script, not your judgment, decides same or different."